**`updateSettings()` in the TypeScript Agent SDK**

`updateSettings()` writes one allowlisted key to a settings file from a TypeScript Claude Agent SDK session. The call below stores an output style, and that style persists for the project's later sessions that load `local` settings. The method lives on the object `query()` returns in a session started with streaming input. Its reference names the key each settings source accepts, when the change takes effect, and the version requirements.

```typescript
// session is the object returned by query()
await session.updateSettings("localSettings", { outputStyle: "Explanatory" });
```